Across her Python notebook for a travel-planning demo, Hannah has typed the same dictionaries a dozen times to record what the traveler asked and what Claude answered. One typo in a key has already cost her an afternoon.

Because the Anthropic API stores no conversation history, her code must maintain the message list, and two small helper functions remove the repetition:

```python
def add_user_message(messages, text):
    user_message = {"role": "user", "content": text}
    messages.append(user_message)

def add_assistant_message(messages, text):
    assistant_message = {"role": "assistant", "content": text}
    messages.append(assistant_message)
```

Hannah calls `add_user_message` for each thing the traveler types and `add_assistant_message` for each reply from Claude. Both take the shared `messages` list and a string, and both append one correctly labeled entry. The helpers only build the list, so she still sends the complete history to Claude with each request.